# Runbook: sorting AWS accounts before offering ZDR for Claude on Amazon Bedrock

Use this runbook when your company serves Claude through Amazon Bedrock and wants to offer zero data retention (ZDR) to its customers ("end customers"). On Bedrock, ZDR applies to a whole AWS account, so setup is repeated for every account that serves end customers.

**1. Contact your Anthropic account team.** Do this before accepting any terms. On cloud platforms the team might need to set up access, and you shouldn't assume ZDR is on until they confirm it. Also ask which of your accounts have ZDR today, because AWS might have turned it on for some.

**2. Compare terms versions.** If the version displayed in Anthropic's Verification Portal is one you've already accepted, there's no need to accept it again.

**3. Determine who decides eligibility.**
- If Anthropic told you that your end customers apply to Anthropic directly, don't check eligibility yourself. Send each end customer an enrollment link and check for approval. They become eligible only after Anthropic approves them.
- Otherwise, you check eligibility.

**4. Route each account.**

| Account state | Next action |
| --- | --- |
| Already has ZDR | No opt-in. Establish which end customers are eligible, and move all other traffic to an account without ZDR. Continue with **Check the models and set the retention mode**. |
| Doesn't have ZDR | Begin at **Request access in AWS**. |

**Common slip:** skipping the access request because the account is already linked in the Verification Portal. An account without ZDR still starts with the request in AWS.